A comic-book shop's recommendation bot stores its personality and tools on Claude Platform as a saved, versioned setup that runs on `claude-sonnet-5-6`. The owner's developer notices the word `beta` in the Python call that prints its history, and he wonders whether an earlier model such as `claude-sonnet-4-6` would take him onto a non-beta path.

```python
for version in client.beta.agents.versions.list(agent.id):
    print(f"Version {version.version}: {version.updated_at.isoformat()}")
```

Switching would change nothing about the status. The saved setup is an agent configuration in Claude Managed Agents, and agent configurations are in beta on every model. Both `claude-sonnet-5-6` and `claude-sonnet-4-6` are supported, and with either one the feature remains beta and requires the beta header `managed-agents-2026-04-01`. He can pick the agent's `model` on other grounds.